A ratio above 3x between a customer's lifetime value (LTV) and customer acquisition cost (CAC) is the target for a healthy business in one Anthropic skill for private equity analysis. The numerator multiplies average revenue per user (ARPU) by gross margin and divides by churn rate. The denominator divides total sales and marketing spend by the number of new customers acquired. Months to recover that cost give the CAC payback period. Results are viewed both blended and segmented into enterprise, SMB and mid-market customers. These definitions come from `unit-economics`, in the private-equity plugin of anthropics/financial-services.